**Claude API Java quickstart: run command? Is Gradle required?**

Gradle and Maven both work. The program is saved as `QuickStart.java` in the Java source directory, usually `src/main/java/`, and its entry point is a top-level `static void main()`. With Gradle:

```bash
gradle run
```

With Maven, name the main class on the command line:

```bash
mvn compile exec:java -Dexec.mainClass=QuickStart
```

The Gradle command needs no class argument, since the quickstart's `build.gradle.kts` applies the `application` plugin and sets `mainClass = "QuickStart"`. For either route, you need JDK 25 or later, the chosen build tool on your `PATH`, and the Anthropic Java SDK (`com.anthropic:anthropic-java`) declared as a dependency in your build file.